Notifications about product numbers arrive all day in a support lead's team channel at a telecom app. Most turn out to be nothing, all are marked urgent, and nobody knows who should respond. The team has started skipping them.

The metrics-review skill in Anthropic's product-management plugin, from the GitHub repository anthropics/knowledge-work-plugins, gives four alert hygiene rules that address this. First, every alert should be actionable: "If you cannot do anything about it, do not alert on it." Second, alerts need regular review and tuning, because too many false positives lead people to ignore all alerts. Third, each alert needs a defined owner, the person who responds when it fires. Fourth, severity levels should be set appropriately, since "Not everything is P0." The support lead can go through the list, drop alerts nobody can act on, name an owner for the rest, and reassign severity.